A new Claude model, including a newer version of the one already in use, is a reason to revisit model choice. Try more ambitious tasks that may have hit a ceiling in the past, and spend a few minutes running go-to tasks across models. Check also whether the more capable model gives the same results at a lower effort, the setting for how hard a model works, since that might make those tasks cheaper.